**The `stream` subcommand of `ant beta:sessions:events`**

`stream`, under `ant beta:sessions:events`, delivers the events of one Claude Managed Agents session to the terminal live. The `--session-id` flag picks the session, and `--format yaml` sets the output format:

```sh
ant beta:sessions:events stream --session-id "$SID" --format yaml
```

Here `$SID` is a shell variable holding the session's ID. Note the command group, which is `beta:sessions:events`, whereas `list`, `retrieve`, `archive` and `delete` sit under `beta:sessions`.